The handout picker in a conference Q&A app still offers slide decks from a workshop that ended two weeks ago. Those decks were uploaded with a one-week lifetime, and choosing one makes the request to Claude fail.

In the Claude Files API, an expired file does not leave the list right away. After `expires_at`, the file's expiration timestamp, its metadata remains readable at `GET /v1/files/{file_id}` for up to 30 days, and the file keeps appearing in list responses during that window. The picker should compare each file's `expires_at` to the current time and hide those in the past. A `null` value means that the file has no expiration.

To clear stale entries sooner, the developer can call `DELETE /v1/files/{file_id}` on an expired file, which removes its metadata immediately. In the Python SDK:

```python
files = client.files.list()
client.files.delete(expired_file_id)
```